A law librarian is assembling feeds for two practice groups, one in health law and one in export controls, and cannot find a subscription link on either agency's page. The Regulatory Source Catalog in the regulatory-legal plugin of Anthropic's claude-for-legal repository, with URLs verified as of May 2026, reports the same gap and gives workarounds. For the HHS Office for Civil Rights (OCR), whose HTML newsroom covers HIPAA enforcement, settlements and guidance, it located no direct RSS, but the HHS-wide press-release feed at `hhs.gov/rss` covers OCR. For Commerce's BIS, whose page at `https://www.bis.gov/news-updates` covers export control updates, the Entity List and final rules, it located no public RSS. The cleanest BIS list is the Federal Register notices index at `bis.gov/regulations/federal-register-notices`.